`disableBrowserExternalNavigation`, a managed setting read by the Claude Code desktop app, reaches beyond the Browser pane. When an organization sets it to `true`, the built-in browser in the desktop app's Cowork and chat is turned off, and that applies to people and to Claude. The Code tab differs: there, localhost dev server previews keep working while external browsing is blocked. The terminal CLI ignores the key.